An inspector at a machine shop rejects a bracket because an edge feels too sharp. She asks Claude to write it up, but neither the drawing nor any spec she has on hand says anything about that edge.

The `ncr-writeup` skill in the Claude for Manufacturing plugin covers this case. A nonconformance report (NCR) has to cite the violated requirement to a document and a locator within it. When the requirement genuinely cannot be found, the skill tells Claude to flag the NCR as blocking and to list what was searched. Claude does not invent a requirement to fill the gap, since the skill never asserts one that it cannot locate. In the site's Quality Register, the page that lists NCRs run through the plugin, the row for this report gets the status `blocked`.